Who sees the failure when an organization has web fetch disabled? It depended on the product. Code calling the Messages API with the web fetch tool in its request got a 400 error back. In Claude Managed Agents, the agent itself received the failure, as an error result for its `web_fetch` call. Both outcomes came from one admin setting, introduced October 20, 2026, on the Claude Console's **Capabilities** page.